# Decision Guide: TodoWrite or the Task Tools?

An application built on the Claude Agent SDK for Python can track Claude's work in one of two forms. Both depend on availability: in Claude Code v2.1.268 and later they are on by default only for Claude Opus 4.7, Claude Sonnet 4.6, Claude Haiku 4.5, and earlier models, and other models must opt in. Once available, Claude Code supplies `TaskCreate`, `TaskGet`, `TaskUpdate`, and `TaskList`. Setting `CLAUDE_CODE_ENABLE_TASKS=0` swaps them for `TodoWrite`.

| Need | `TodoWrite` | Task tools |
| :- | :- | :- |
| Unit of input | A `todos` list | One task per create or update call |
| Identifier | None in the item fields | `id` assigned by `TaskCreate` |
| Text | `content` | `subject` and `description` |
| In-progress label | `activeForm` | `activeForm` (optional) |
| Dependencies | No field | `addBlocks`, `addBlockedBy` |
| Owner and metadata | No fields | `owner`, `metadata` |

**Choose `TodoWrite`** when a flat checklist is enough. Each item has `content`, `activeForm`, and a `status` of `"pending"`, `"in_progress"`, or `"completed"`. The output gives `oldTodos` and `newTodos`, the list before and after the update, with the same three fields.

**Keep the Task tools** when tasks need individual addressing. `TaskCreate` accepts a short `subject`, a detailed `description`, an optional present-tense `activeForm`, and an optional `metadata` dict, and it returns a `task` with `id`, `subject`, and an optional saved `description`. `TaskUpdate` then patches the task named by the required `taskId`. It can change `status`, `subject`, `description`, `activeForm`, `owner`, or `metadata`, add IDs this task blocks through `addBlocks`, or add IDs blocking it through `addBlockedBy`.

Only `TaskUpdate` accepts a fourth status, `"deleted"`. `TaskGet` and `TaskList` return just the three statuses that `TodoWrite` also uses.